`>=1,<2` is a version specifier that keeps the `anthropic` Python package on the 1.x major version: it accepts 1.x releases and excludes 2.x. In a 0.x to 1.x upgrade it is the fallback pin, used when the published releases can't be checked, for example with no network access. A pin written this way should be reported as unverified.

```text
anthropic>=1,<2
```